**Q: OK, I ran all my test questions through Claude and have a pile of responses. What now? How do they turn into something measurable?**

They go to a grader. That is step 4 of a prompt evaluation workflow for Claude. The grader evaluates the quality of each response, and it does so by examining two things together: the original question and Claude's answer. So keep the results paired up, for example "How far away is the Moon?" alongside the answer that Claude returned for it, and pass each pair in. The grader gives every pair an objective score, typically from 1 to 10. Averaging those scores across the whole set of test questions produces a single measurement for that version of your prompt.